**Tasting notes with nothing to back them up**

A wine-shop assistant answers two kinds of question. When it searches the web for a region's history, references come attached. When a customer links to a winery's page and asks about aging, the answer has none, and the developer suspects a parsing bug.

The two Claude tools simply differ. Web search always has citations enabled. For the web fetch tool, citations are optional and disabled by default. Claude can cite specific passages from fetched documents only when the tool definition turns them on. In a Messages API request with the Python SDK:

```python
tools=[{
    "type": "web_fetch_20250910",
    "name": "web_fetch",
    "citations": {"enabled": True},
}]
```

The JSON form is `"citations": {"enabled": true}`. On Claude Managed Agents, web fetch comes without the `citations` option.